**I assumed the Ruby SDK's Bedrock client only works with IAM credentials. We'd rather not manage roles for this app. Are we stuck?**

No. Amazon Bedrock accepts a bearer token as an alternative to AWS credentials, and the Anthropic Ruby SDK lets you supply one when you create `Anthropic::BedrockClient`. Pass the token as `api_key` and the region as `aws_region`, then call `client.messages.create` with `model`, `max_tokens` and `messages`:

```ruby
require "anthropic"

client = Anthropic::BedrockClient.new(
  api_key: "your-bearer-token",
  aws_region: "us-west-2"
)

message = client.messages.create(
  model: "us.anthropic.claude-opus-4-6-v1",
  max_tokens: 1024,
  messages: [{role: "user", content: "Hello!"}]
)
puts message.content.first.text
```

The example calls Claude Opus 4.6 on the `bedrock-runtime` endpoint. Here `api_key` holds the Bedrock bearer token.